**Q: Most of the skill names in Adspirer Social Ads are self-explanatory, but what is `adspirer-social-ads-tools` for, and when does it come into play?**

That skill discovers and calls Meta and TikTok advertising tools through the Adspirer Social Ads connection. Its place is before tool calls, where it serves three purposes: checking schemas, choosing between read and write operations, and handling errors. The other skills in Adspirer's plugin for Claude are organized around marketing tasks such as creative or campaign launch, whereas `adspirer-social-ads-tools` deals with finding the advertising tools and calling them.